`ant profile list` is the command that lists profiles in `ant`, the Claude Platform CLI. The CLI stores each sign-in under a profile, so a developer who has signed in to more than one workspace under separate names has several of them. The command sits in the `ant profile` group beside `ant profile get` and `ant profile set`.

```bash
ant profile list
```